Drafting a review is easier with the relevant material at hand, and running a review cycle means knowing who is still outstanding. A reviewer working in Claude can gather feedback, AI recaps and 1:1 notes as context for a draft, follow a cycle's progress, and see who is done and who needs a nudge. A sample request is "Who hasn't finished their reviews in the Q3 cycle?" These performance review features belong to the Windmill HR connector, which links Claude to Windmill.